**Q: What's `determination_made_at` for?**

It marks the moment an investigation determined that a supplier caused a defect. In Claude for Manufacturing, Anthropic's plugin for plant work, the root-cause-capa skill emits a supplier-caused flag when purchased material is the leading candidate cause, and it has Claude stamp `determination_made_at` when that flag goes out. Claude is also told to explain the stamp in one line: "determination_made_at is the middle timestamp of Chain 5's escape-to-RFQ metric; it cannot be reconstructed afterwards." Chain 5 is the chain of plugin work that the flag triggers, and RFQ means request for quote.

The stamp divides the time spent investigating from the sourcing handoff that follows. Leave it out and those two periods collapse into a single number.